**"Enter model name", "No Claude model", and "Model unavailable" in Claude for M365**

The "Enter model name" screen and the errors starting with "No Claude model" or "Model unavailable" share one meaning in the Claude for M365 Office add-ins: the add-in found no Claude models when it connected. The connection path decides which one usually appears. Sign-in through an LLM gateway, such as LiteLLM, Portkey, or Kong, usually stops at "Enter model name". The paths that call a cloud provider directly (Bedrock direct, Vertex AI direct, and Foundry direct) usually produce one of the two error messages.